One hour (3600 seconds) is the longest gap between issue time and expiry that a Claude API federation issuer allows by default for its JWT assertions. An admin can set the limit as low as 1 second or as high as 176400 seconds (49 hours). Both `iat` and `exp` have to be present in every assertion; leaving out `iat` gets it rejected. The parameter on the beta `POST /v1/organizations/federation_issuers` endpoint is `max_jwt_lifetime_seconds`.

```json
{ "name": "github-actions", "issuer_url": "https://token.actions.githubusercontent.com", "max_jwt_lifetime_seconds": 176400 }
```